Once a Claude Managed Agents (beta) session has been created without a spending cap, there is no adding one to it later. Anyone who wants to limit a session's spending must decide on the amount beforehand and include it in the creation request. In the Rust SDK, that means chaining `.budget(...)` onto `SessionCreateParams` before the create call.

```rust
let cap = BetaMonetaryAmount::builder().amount("500").currency(BetaCurrency::Usd).build(); // cents: $5
let params = SessionCreateParams::builder()
    .agent(&agent_id)
    .environment_id(&environment_id)
    .build()
    .budget(BetaManagedAgentsBudget::limit(cap)); // set before creation
```